**My tool hits a bad order ID. What's the right way to fail?**

*I built a lookup tool with `betaZodTool` in the Anthropic TypeScript SDK. Sometimes the ID that arrives doesn't exist, and I want Claude to be told that the call failed.*

Throw a `ToolError` from the tool's `run` function. The class is imported from `@anthropic-ai/sdk/resources/beta/messages`, and it reports the failure back to the model when the tool runs under the beta `client.beta.messages.toolRunner()`. Give it a string or text blocks and nothing else, because the Claude API rejects an error result that holds any other content.

```typescript
import { betaZodTool } from "@anthropic-ai/sdk/helpers/beta/zod";
import { ToolError } from "@anthropic-ai/sdk/resources/beta/messages";
import { z } from "zod";

const orderTool = betaZodTool({
  name: "find_order",
  inputSchema: z.object({ id: z.string() }),
  description: "Look up an order by ID",
  run: async (input) => {
    const order = await findOrder(input.id); // your own function
    if (!order) {
      throw new ToolError(`No order with ID ${input.id}`);
    }
    return `Status: ${order.status}`;
  }
});
```